A finance analyst, Robert, compares the cost numbers that developers see in Claude Code with the company's negotiated contract and finds they don't match. The tool was showing public prices, while the company pays discounted rates.

Claude Code 2.1.243 added the `modelPricing` managed setting for this gap. With it, an organization's contracted per-model rates and its discount multiplier are used instead of list price. The change reaches three places: the `/cost` command, the status line and the cost figures in telemetry.

Because `modelPricing` is a managed setting, Robert takes the contract figures to whoever maintains the organization's managed settings for Claude Code. Once it is set, a developer who runs `/cost` sees a figure based on the contracted rates and multiplier.